Letting lawyers respond faster while concentrating on complex issues is the stated purpose of one partner-built tool in Anthropic's Claude for Legal gallery. It produces automated, audit-ready first drafts from material a team already has: its precedents, its standard objections and its templates. PwC built this artifact, an interactive tool that runs in Claude, and it is named Subpoena Response Tool.